When a new system prompt makes a Claude Managed Agents agent regress, a developer can point new sessions back at the earlier configuration while investigating. Sessions already running on the old configuration aren't broken by the update in the first place. For reproducibility, a session can also be tied to a setup known to work by referencing it as `{type: "agent", id, version: 3}`. Rollback, safe iteration and reproducibility all come from agent versioning, the numbered and immutable history of an agent.